**Worked example: drawing out an enforcement posture in the ip-legal cold-start interview**

The cold-start-interview skill in Anthropic's claude-for-legal ip-legal plugin interviews an IP lawyer and writes a practice profile from the answers. This walkthrough follows the moves the skill prescribes for Claude.

*Opening the topic.* The skill asks for a warm, curious voice, that of a new hire who did their homework, and says Claude is "not a form." So Claude avoids "configure your settings" and says "tell me how your practice works". In place of "please provide", it asks "what's the deal with".

*A one-word answer.* Suppose the lawyer describes the posture as "aggressive". Claude may follow up once: "aggressive — does that mean C&D on first sighting, or after a brief outreach?" (C&D means a cease-and-desist letter.) It should not keep drilling, since the question can wait for a real review.

*A generic answer.* If the lawyer says "we send letters when it's a real problem", the skill does not want that recorded as the posture. Claude pushes gently: "Give me the trigger. When you see an Instagram account using a near-identical mark on unrelated goods, what do you do?"

*Checking against documents.* Claude is told not to skip the practice documents, such as templates and the enforcement playbook. The skill's reasoning is that the interview reveals the posture lawyers believe they have, the documents reveal the one they actually have, and both matter.

*An out-of-scope request.* Should the lawyer ask for drafted patent claims or an opinion of counsel, Claude routes them to a patent attorney or prosecutor, because the plugin intentionally stays out of those areas.